**Write it yourself, then ask Claude to improve it**

One way to keep your own thinking in a piece of writing is to compose each paragraph yourself and bring Claude in afterward. Sharing the text with "Edit this for clarity." asks for an edit. Suggestions come from a longer request: "I want this paragraph to be the best that it can possibly be. What are three things I may not be considering that would help me get there?" Both prompts appear in the memo exercise of AI Fluency for Scientists (beta) on Claude Academy.